**`AnthropicBedrock` in Python: a US regional call**

`AnthropicBedrock`, imported from the `anthropic` Python package, is the client for Claude on Amazon Bedrock's `bedrock-runtime` endpoint. Its `aws_region` argument sets the AWS region, and a `us.` model ID selects the US regional endpoint (CRIS). For models numbered 4.6 or lower, such as Claude Opus 4.6 here, install with `pip install -U "anthropic[bedrock]<2"`, because they don't support API version `2026-10-21` on Bedrock.

```python
from anthropic import AnthropicBedrock

client = AnthropicBedrock(aws_region="us-west-2")

message = client.messages.create(
    model="us.anthropic.claude-opus-4-6-v1",
    max_tokens=256,
    messages=[{"role": "user", "content": "Hello, world"}],
)
```